Tired of typing nested brackets into URLs, an operations engineer at a ferry operator would like to pull Claude cost reports from the command line with ordinary flags.

The `ant` CLI and the SDK build those URL forms for the Usage and Cost Analytics API from three parameters (beta, header `analytics-usage-cost-2026-08-24`):

- `group_by` (CLI `--group-by`) takes the text after `group_by[]=`, such as `claude_project_id` or `tags.claude_project[vessel]`.
- `claude_project_ids` (CLI `--claude-project-id`) takes project IDs.
- `tags` (CLI `--tags`) nests each project tag key and its values under `claude_project`.

In JSON, the filter for one vessel looks like this:

```json
{"claude_project": {"vessel": ["Osprey"]}}
```

Both tools encode keys and values, so the engineer passes them as plain text. The result still ends up in the URL, which means `vessel` and `Osprey` can appear in request logs.